Five recording states get their own `switch` case in the Windows cloud recording example of the partner-built Zoom plugin, in Anthropic's `knowledge-work-plugins` repository. A recording that has begun is reported as `RecordingStatus_Start`, one that has ended as `RecordingStatus_Stop`, and a paused one as `RecordingStatus_Pause`. While connecting, the value is `RecordingStatus_Connecting`, and a stop caused by a full disk arrives as `RecordingStatus_DiskFull`. One of the cases looks like this:

```cpp
case RecordingStatus_Connecting:
    std::cout << "Recording connecting..." << std::endl;
    break;
```

All five are values of the Zoom Video SDK's `RecordingStatus`.